A tutoring app on the Claude API alternates between explaining and quizzing, and it wants its cached conversation to survive each switch. It can state the new mode in message content, which lands after the cached history. It can also give Claude a tool whose job is to record the transition. What it should not do is send a different tool list per mode, because tools come first in the rendered prompt and any change to them invalidates the whole cache. Sorting the fixed list by name, known as deterministic serialization, keeps it byte-stable.